# A user's guide to filling in tags in Claude Desktop on 3P

If your administrator has set up usage tags (beta) in Claude Desktop on 3P, you will see labels such as `client` or `team` that record what your work is for, so that your organization can see its cost. Project tags need Claude Desktop 18.57950.1 or later. Tagging a chat, session, or scheduled task needs 19.28495.1 or later, and your administrator has to allow it for work outside projects.

**Projects.** You fill in the tags when you create a project, and you can find them afterward in the **Tags** section of the project's page. Whatever is inside the project takes the project's tags and can't be given different ones.

**Chats and sessions.** Open the **+** menu and choose **Tags**. To switch a value later, select the tag in the title bar. Your change counts from the next message you send, or from a later message if Claude is still working. Code sessions are the exception, because their tags are fixed once the session starts.

**Scheduled tasks.** The task's form has the tag fields, and every run of the task is labeled with those values. When Claude schedules a task for you, the task inherits the tags of the chat or session that made it.

**Starting values.** A new chat, session, or scheduled task begins with the values you last chose on that computer. If you move from one client's work to another's, check the tags before you begin, especially ahead of a Code session. Quick Entry applies the same last-chosen values but doesn't display them.